Two services power a climbing-gym assistant: one condenses long chats and another answers members. Whenever a chat has been condensed, the answering service gets a 400 validation error saying `compaction` is not one of the expected content block types.

Nothing is wrong with the block. On-demand compaction on the Claude API is in beta, and the `compact-2026-09-04` header is needed on the request that asks for the summary and on every later request that carries the signed block. The answering service left it out, and this error message doesn't mention the header. In Python:

```python
response = client.beta.messages.create(
    model="claude-opus-5-6",
    max_tokens=8192,
    betas=["compact-2026-09-04"],
    messages=history,
)
```

The same omission on the compaction request itself is easier to spot. That 400 says the `compaction` parameter `requires anthropic-beta: compact-2026-09-04`.